**Reporting tabs and downloads in a form the Claude API accepts**

Give each tab a unique `tab_id`, and mark exactly one `active: true` whenever `tabs` has entries. List any tab named by `tab_opened` in `tabs`. Send one state change at most per `download_id`, use only fields that the change's `type` declares, and keep fields within their limits. Attach the report no more than once per result, only to non-error results of browser member tool calls. Violations bring an `invalid_request_error` for the `browser_state` block of the browser use tool (`browser_toolset_20260801`).

```json
{
  "type": "browser_state",
  "tabs": [
    { "tab_id": "tab-1", "title": "Documentation", "url": "https://example.com/docs", "active": true },
    { "tab_id": "tab-2", "title": "Pricing", "url": "https://example.com/pricing" }
  ],
  "state_changes": [{ "type": "tab_opened", "tab_id": "tab-2" }]
}
```